An alert for a parking-garage operator fires only when its recurring occupancy-forecast job gets paused. The alert has stayed quiet all week, yet no forecasts exist, and each attempt in the history shows `session_creation_rejected_error`.

The job is a scheduled deployment in Claude Managed Agents (beta, `managed-agents-2026-04-01`), which creates an agent session on a cron schedule. It was created with `async_tools: {type: "enabled"}`, the setting that gives each run's session async tools, which change how a client answers calls. A run that can't have async tools fails with `session_creation_rejected_error`, and the deployment does not pause. That explains the silent alert: the schedule stays active while runs fail.

If runs keep failing this way, update the deployment with this field:

```json
"async_tools": {"type": "disabled"}
```

The alert should also watch failed runs, through `deployment_run.*` webhook events for scheduled runs or `GET /v1/deployment_runs?deployment_id=...&has_error=true`.